**What a remote listing in the MCP Registry does and does not prove**

Control of a remote endpoint, such as `https://weather.example.com/mcp`, is not something the MCP Registry confirms when a remote Model Context Protocol (MCP) server is published. This holds under every authentication method that the Registry, which is in preview, supports. What it does confirm is that the publisher controls the namespace written in one field of the server's `server.json` metadata file, and that field is `name`.